The Claude Enterprise Analytics API reports engagement, adoption, and cost data for a whole organization. It is available to Claude Enterprise organizations and spans several Claude products, including chat, projects and Claude Code. Requests authenticate with an Analytics API key, a key type that is created in claude.ai.